A backend developer at a furniture retailer is writing a cleanup script. His notes list several identifiers from an old Claude API experiment, and he isn't sure which one tells the API what to throw away or where in the request it goes.

The beta Delete a Memory Store endpoint of the Claude API takes exactly one path parameter, `memory_store_id`. It is a string, it names the memory store to delete, and it has the form `memstore_...`. That prefix tells him which entries in his notes qualify. The value goes into the URL path itself:

```
DELETE /v1/memory_stores/{memory_store_id}
```

Since this one value decides what disappears, he should check it carefully. Deleting a memory store also deletes all the memories and memory versions inside it, and the operation can't be undone.